**Q: If last night's export never shows up, does morning-plant-pulse still produce a report? I was told it does.**

You were told correctly. The morning-plant-pulse skill in Claude for Manufacturing completes the run anyway and states the gap at the top. It treats a missing export as a finding to report, not an exception that halts the run. A publish that fails is handled as the same kind of gap: the run falls back and says so. The skill's reasoning is that silence, stale data and a crashed run all read the same way to a supervisor at 6am, as nothing to look at.